In a Claude Team or Enterprise organization, one artifact can be shareable with anyone holding its link while all the others stay closed to public links. That situation results from an organization Owner selecting "Allow external sharing" for the one artifact. After that step, the person who owns the artifact is able to share it by link, and External sharing is still off everywhere else in the organization.